**What has Zingage done when it escalated something serious and the on-call human never answered?**

One scenario in Anthropic's case study on the Claude-powered home care platform shows this. An elderly patient fell at home on a Saturday evening. EMS responded and cleared her, and she refused hospital transport. Zingage escalated to the on-call administrator and got no response. It then made a judgment call that a fall requiring EMS, with an elderly patient home alone, warranted notifying her son. Zingage coordinated a wellness check, updated the family, and documented every step. The case took fifty-six minutes with zero human administrator involvement.